To find out what permissions a compliance role has, a caller of Anthropic's Compliance API appends `/permissions` to that role's path. The role itself is fetched with the organization's `{org_uuid}` and the role's `{role_id}`, and the organization's roles are listed at the shorter `roles` path. These operations are List Compliance Role Permissions, Get Compliance Role and List Compliance Roles:

```http
GET /v1/compliance/organizations/{org_uuid}/roles/{role_id}/permissions
GET /v1/compliance/organizations/{org_uuid}/roles/{role_id}
GET /v1/compliance/organizations/{org_uuid}/roles
```